Launches, partnerships, acquisitions, investments and leadership changes are the kinds of news and events that Draup gives as examples of "Signals" about a company. Sellers and account teams can ask for them while researching an account, and the answers are grounded in Draup's proprietary data. The Claude marketplace plugin that surfaces these signals is Draup for Sales.